After several test runs, Ingrid, who runs a translation agency, suspects her agent project has loose ends: old runs lying around and perhaps a date typed into the scheduled kickoff message.

The hygiene sweep in the `wrap-up` skill of anthropics/launch-your-agent handles such leftovers as part of closing out a Claude Managed Agent build. It has Claude do four things:

- archive finished sessions
- check the deployment's `initial_events` for literal dates
- check that the API key only ever lived in `.env`
- save a passed run as `evals/case-01/expected.md` if there is no golden case yet

The last step applies only when no such reference case exists. Ingrid triggers the sweep by running `/wrap-up` in Claude Code, where it comes after the "Here's what's next" suggestions and before the closing line.